A special education co-teacher is preparing handouts for a middle school lab and is unsure how much of each diagram and table to fill in ahead of time. The science reference of Anthropic's `k12-lesson-differentiation` skill draws the line in rule R4, which lists below-level scaffolds that keep the thinking with students.

A partial model template is a structured diagram that students populate, not a completed diagram they label. A guided data table arrives with column headers and units pre-filled, and students fill in observations, not the interpretation. A structured observation sheet gives explicit prompts such as "Draw what you see. Label any changes. Circle anything unexpected." Vocabulary support means word banks or brief glossaries at the top of the task, at header level, with everyday-language definitions included.

So her table gets headers and units, and the cells stay empty for students to complete.